**Less context, and the right document first**

Two outcomes matter when choosing how to retrieve documents for Claude: how much context the ranking consumes and whether the correct document lands at the top. One method, according to the Claude Cookbook's "Summarization with Claude" guide of August 7, 2024, needs less context than traditional Retrieval-Augmented Generation (RAG) and so ranks more efficiently. On specific tasks it also beats other RAG methods, putting the correct document in first place consistently. The method ranks per-document summaries and is known as Summary Indexed Documents.